# Code review: `effort` frontmatter in a Claude Code skill

The pull request adds these lines to the frontmatter of a bug-fixing skill's markdown file:

```yaml
---
effort: high
context: fork
---
```

**Choice of level: approved.** Effort determines how much Claude reasons, and `high` fits work where verification matters or edge cases are likely. Repairing a bug in an existing codebase is that kind of work. `xhigh` would give deeper reasoning, at a higher token spend.

**Scope: correct the description.** The author wrote that the level "lasts for the session". It does not. A skill's `effort` normally holds until the end of the turn in which the skill runs. Because this skill sets `context: fork`, the level covers the forked subagent's run instead. An `effort` field in a subagent's own file follows a third rule: it applies while the subagent runs, unless the invocation overrides it.

**Precedence: one claim is too strong.** The author says that the skill "always runs at `high`". While the frontmatter applies, it does beat whatever level a user launches with, saves or picks. Two things still win over it. A `maxEffortLevel` setting or an organization effort cap limits the level at which the skill runs. The `CLAUDE_CODE_EFFORT_LEVEL` environment variable, when set to a level, applies in its place.

**Test script: needs a change.** The launcher contains this line:

```bash
export CLAUDE_CODE_EFFORT_LEVEL=low
```

A level name in this variable sets the effort level, so the test runs the skill at `low` and never exercises the frontmatter. Remove the variable from the environment. Assigning it the string `unset` is a different thing: that value, like `auto`, tells Claude Code to send no effort level.